Three platforms for direct Messages API calls, two for Managed Agents: that is the coverage for the single Haiku model whose inference geography can be chosen. The Claude API and Claude Platform on AWS handle both APIs, while Claude Models on Google Cloud (Anthropic managed) is listed for the Messages API alone. The model is Claude Haiku 5.5, and the control is the `inference_geo` setting of Claude Platform data residency.